Listing the two tools you want is shorter than disabling the six you don't. For a Claude Managed Agents agent limited to shell commands (`bash`) and file reading (`read`), switch the eight prebuilt tools off by default and opt in to those two by name.

```json
{"tools": [{"type": "agent_toolset_20260401", "default_config": {"enabled": false, "permission_policy": {"type": "auto"}}, "configs": [{"name": "bash", "enabled": true}, {"name": "read", "enabled": true}]}]}
```

The off switch is `"enabled": false` in the `default_config` of `agent_toolset_20260401`, which here also sets `auto` as the permission policy so that the server evaluates each call.